**Filtering for an event that the Python SDK doesn't model**

Searching the SDK for a type that represents finished output copying on a self-hosted Claude Managed Agents server turns up nothing, because none exists. In Python, filter with ordinary strings and send the files beta, which file events need in the `anthropic-beta` header:

```python
betas = ["managed-agents-2026-04-01", "self-hosted-files-2026-12-09"]
event_types: list = ["user.tool_result", "session.files_synced"]
events = client.beta.sessions.events.list(
    session_id, types=event_types, order="desc", limit=1, betas=betas
)
```

The event in question, `session.files_synced`, is in preview like other file events and may change.